Get Project Tag Key is a beta organization endpoint in the Claude API that retrieves a single project tag key. The key is identified by the `project_tag_key_id` segment at the end of the path. Archive status does not limit the lookup: the endpoint returns the tag key whether it is archived or not.

```
GET /v1/organizations/apps/project_tag_keys/{project_tag_key_id}
```